`advisor_redacted_result` is the block that carries encrypted advice from the advisor tool, a beta feature that pairs an executor model with an advisor model that gives it advice. A client can't read the text inside this block. A Claude Fable 5.2 executor accepts just two advisors, Claude Fable 5.2 and Claude Mythos 5.2, and both return advice this way. Claude Opus 4.8 executors could pair with an advisor that answered in plaintext, such as Claude Opus 4.8. Code that reads the advice text must lose that dependency when it migrates.